**Export and import between computers** is a setting that an administrator turns on for an organization using Claude Desktop with Claude for Government. If the organization hasn't turned it on, a member who wants to export may find that the **Import & export** page, or its **Export…** button, is missing. An out-of-date app causes the same symptom, so update Claude Desktop to the latest version first, and ask your administrator to turn on the setting only if the page or button is still absent.